Two cofounders of a trivia game generator disagree about declined prompts. One wants Anthropic to choose the backup model, and the other wants to choose it herself.

Both options exist in server-side fallback, a beta feature of the Claude Messages API that reruns a refused request on another model. Its `fallbacks` field takes two forms:

```python
fallbacks="default"
```

```python
fallbacks=[{"model": "claude-opus-5"}, {"model": "claude-opus-4-8"}]
```

The string `"default"` retries on the model that Anthropic recommends for the refusal's category. If that category has no recommended model, the request stays refused.

The list holds up to three entries, and the API tries them in order until one answers. Every entry must be one of the requested model's permitted fallback models. The list shown here goes with a request to `claude-opus-5-5`. Either form needs the `server-side-fallback-2026-07-01` beta on each request.